**The `settings/` examples in claude-code-playground**

The GitHub repository anthropics/claude-code-playground has a directory named `claude-code/` that records how people on the team actually configure Claude Code. Each of its subdirectories holds one kind of setup, and `claude-code/settings/` is the one devoted to `settings.json`.

Two sorts of material appear there: example `settings.json` files and fragments of such files. The topics they cover are permissions, environment, hook registration, and model and tool preferences.

The layout is one folder per example. Alongside the settings themselves, every folder carries a README that explains the choices made in that example. That README is based on `_template/README.md`, the template that every entry under `claude-code/` follows. Entries also follow a pre-flight checklist, stored as `_template/PREFLIGHT.md`.

The status of these examples limits how they should be read. The README of `claude-code/` says of all its entries, "These are personal setups shared as-is, not recommendations." A permissions fragment in `claude-code/settings/` therefore shows one personal configuration, with the reasoning written next to it, and is not offered as advice on how Claude Code ought to be configured.

For the full reference on settings, the directory's own README points to the Claude Code settings documentation at https://docs.claude.com/en/docs/claude-code/settings.